**Q: Okay, the assistant-ui Managed Agents quickstart is up on localhost. How do I actually confirm it's all working end to end?**

The setup checklist has three checks. First, drag `sample_data/sales.csv` onto the composer, click *Summarize the attached spreadsheet*, and send. Expect a file card, then an Allow/Deny gate on the first `bash` command. Deny it once with a note to watch the agent adapt, then Allow the next one.

Second, ask *"Chart revenue by month."* A card from `show_chart`, the agent's custom charting tool, should render inline.

Third, reload the page mid-conversation. The history, the settled gates and the sidebar title should all come back.